**`stop_details` in the Claude Messages API**

`stop_details` is the response object that carries information about a refusal in the Claude Messages API. For every stop reason other than `refusal`, its value is `null`, as in this abridged response:

```json
{
  "stop_reason": "tool_use",
  "stop_details": null
}
```

One feature changes the rule. With Resumable Messages turned on, every response has `stop_details`, whatever the stop reason, and the object's `type` field repeats the value of `stop_reason`.